Checking which of an installed plugin's options are set, or saving new values from stdin, can be done from a shell or script without opening the `/plugin` panel in Claude Code. The options in question are the `userConfig` options that a plugin's manifest declares, and the subcommand that handles them is `plugin configure`, available in Claude Code v2.1.285 and later. It takes the plugin's full id:

```bash
claude plugin configure formatter@my-marketplace
```